# Runbook: caching for a screenshot-driven desktop agent

This runbook applies to Claude API agents built on the computer use toolset; the browser use toolset follows identical rules. A `cache_control` marker, written `{"type": "ephemeral"}`, sets a breakpoint where the cached prefix ends, and each request allows four.

**1. Cache the definition at the toolset level.** Write the marker on the toolset entry. The breakpoint lands right after the toolset's definition. Do not move it into a member's `configs` entry, where it isn't accepted: the members are loaded as a single definition.

**2. Use no more than one marker per turn.** In a batch action, any member `tool_use` or `tool_result` block of the turn may carry `cache_control`. Wherever it is placed, it takes effect at the end of the batch. Suppose a turn has three member results and each is marked. The agent gains a single breakpoint and spends three of its four allowed markers; with the toolset marker from step 1, nothing is left.

**3. Watch for images appearing or disappearing.** A change between images present and images absent invalidates the messages cache, and screenshot presence matters here for the same reason.

**4. Hold related settings steady.** Changing `disable_parallel_tool_use` invalidates the messages cache. So does any change to thinking parameters, which also invalidates the tool and system caches on models that render the thinking configuration ahead of them.